Agentic SOAR, the adaptive form of Security Orchestration, Automation, and Response, is powerful, and its blast radius can be significant, according to Anthropic's Zero Trust for AI agents guide. The guide therefore applies the same Zero Trust principles to defensive agents as to other autonomous systems and says they should not be trusted blindly. It names three measures: verified integrity, limited blast radius and clear escalation paths. Defensive agent actions should also be logged, traced and reviewed like any other agent activity, which ensures accountability and enables defensive capabilities to improve over time.